**`VIDEO_SINGLE_INDIVIDUAL_STREAM` in Zoom RTMS**

`VIDEO_SINGLE_INDIVIDUAL_STREAM` is the individual video mode of Zoom RTMS, and turning it on is not enough to get frames. The troubleshooting guide in the Zoom Plugin for Claude says an app using it must also subscribe to the `PARTICIPANT_VIDEO_ON` / `PARTICIPANT_VIDEO_OFF` events and send `VIDEO_SUBSCRIPTION_REQ` with a live `user_id`. Each new request replaces the previous participant stream rather than adding another.